**Timeline of a coding task: where advisor calls land**

Picture an executor model adding pagination to an API endpoint. It has Claude's advisor tool (beta, type `advisor_20260301` in the Messages API, with `claude-opus-5-6` as advisor) and Anthropic's suggested timing block in its system prompt. The block asks for this sequence.

**Phase 1: orientation, no call yet.** The executor finds the handler and reads its tests. Locating files and fetching sources are not substantive work.

**Phase 2: first call.** With a few exploratory reads in the transcript, and before writing, settling on an interpretation or building on an assumption, the executor calls `advisor()`. It passes no parameters. The block describes the tool as backed by a stronger reviewer model that automatically receives the task, the tool calls made and the results seen.

**Phase 3: substantive work.** Writing and editing proceed. Two situations call for a consultation here: being stuck (recurring errors, an approach that won't converge, results that don't fit) and considering a different approach.

**Phase 4: make it durable.** Believing the task complete, the executor writes the files and commits. If the session ends while the advisor is working, saved work persists and unwritten work does not.

**Phase 5: completion call.** The advisor now reads the file writes and test outputs.

Phases 2 and 5 are the block's minimum for tasks longer than a few steps. They also match the two timings behind the tool's gain on coding and agent tasks, an early call and, for difficult tasks, a final one. That gain, higher intelligence at similar cost, appears when total tool calls and conversation length fall. On a short reactive task, where fresh tool output dictates the next move, the executor needn't keep calling, because the first call delivers most of the value.